The datapack-builder skill in the investment-banking plugin of Anthropic's financial-services repository sets formatting rules for each workbook tab. Headers are bold, left-aligned and 11pt. Financial data in millions uses the currency format `$#,##0.0`, while operational data uses `#,##0` with no dollar sign. Percentages use `0.0%`. Years are stored as text to prevent comma insertion. Negatives use accounting format with parentheses. Single underlines go above subtotals and double underlines go below totals.